**Delegating a model upgrade for a Google-managed Claude project**

Developers who call Claude through Claude Models on Google Cloud (Google managed) and want their code on a newer model don't have to perform the migration themselves. Claude Code can do it. A project written for Claude Opus 4.6 (`claude-opus-4-6`), for instance, can be handed over by entering one line in Claude Code:

```text
/claude-api migrate this project to the latest Claude Opus model
```